**Q: A blog post told me to use Claude Code's "headless mode" with `-p`, but I can't find headless mode anywhere in the current docs. Was it removed?**

No, only the name changed. Headless mode is now called non-interactive mode in Claude Code. The flag is still `-p`, and the behavior is the same as before, so the rename gives you nothing to fix in a command that already uses `-p`. The old term lingers in older docs, blog posts and community content, which is why you ran into it. When you search the Claude Code docs, type "non-interactive mode" and you'll be using the current name for the feature that the post described.